Nadia runs a paragliding school and maintains a small tool that reports conditions hour by hour. The data is naturally a list, yet she has been nesting it in a wrapper object because earlier Model Context Protocol (MCP) rules required `structuredContent`, a tool's structured result, to be an object.

The `get-weather-forecast` demo tool for MCP proposal SEP-2106 (created 2026-01-06), added to the `everything` server, shows the unwrapped form and matches the proposal's motivating example. Its `outputSchema` is `z.array(HourlyForecastSchema)`, an array type at the root, and its `structuredContent` is the array itself, `[{hour, temp, conditions}, ...]`:

```json
[
  { "hour": "09:00", "temp": 68, "conditions": "sunny" },
  { "hour": "10:00", "temp": 72, "conditions": "partly cloudy" }
]
```

If Nadia copies the pattern, her server must also emit a `TextContent` block with the serialized JSON, since older clients may reject arrays.